**Q: Discovery call talking points in the Common Room call-prep skill: is there a set format?**

Yes. The call-types guide, a reference file of the call-prep skill in the partner-built Common Room plugin, gives Discovery call talking points a three-step structure: "Signal -> question -> how you might help." Each talking point opens with a signal, such as one that triggered the meeting. It then moves to a question, which the guide says should be open-ended and tied to that signal, and it ends with how the seller might help. The guide's stated goal for a Discovery call is to understand the prospect's pain, context and fit.